Yusuf develops software for an agricultural cooperative. His applications so far have handled only written text, and the growers now want one that works with more than one kind of input. He already uses a data framework and would like an example that stays within it.

An application that handles more than one kind of data is called multi-modal. Yusuf's framework is LlamaIndex, a data framework for LLM-based applications that benefit from context augmentation, and Anthropic's Claude Cookbooks cover this case. In the GitHub repository anthropics/claude-cookbooks, the `third_party/LlamaIndex` folder includes `Multi_Modal.ipynb`, a notebook that helps developers build multi-modal applications using LlamaIndex. It is the last of the six notebooks listed in that folder, all of which are cookbooks for building LLM applications using Anthropic and LlamaIndex. To make the most of Claude Cookbooks examples, Yusuf needs a Claude API key.